**I rely on VoiceOver, and in Claude Code's VS Code extension an announcement kept interrupting the end of Claude's answer. Has anything been done about that?**

Yes, Claude Code 2.1.336 improved screen reader support in the VS Code extension to address it. The announcement "Ready for your input." no longer cuts off Claude's last reply in VoiceOver.

A second screen reader improvement shipped in the same version and concerns repetition. The extension's new look, its updated appearance, stops saying an agent's state twice. The VoiceOver item is listed without a condition on which look you use, while the fix for the doubled agent state is described for the new look.